The async tools sequence on the Claude Messages API (stable, select models such as Claude Sonnet 5.6) has four stages:

1. Claude calls the slow tool with a `tool_use` block.
2. The application starts the work and promptly returns a `tool_result` block with `status: "running"`.
3. The conversation continues, with other calls and replies to the user, until Claude waits or ends its turn.
4. When the tool's output is ready, the application sends it in another `tool_result` block, and Claude answers.